To find out later when a file was uploaded, downloaded, or deleted through the Claude Console, a CLI sign-in, or a Developer API key, your organization needs logging in place beforehand, because anything done while it is off leaves no recoverable record. File listings and metadata lookups are never captured. For the Claude Files API, this trail is the Activity Feed of the Compliance API, which labels the events `platform_file_uploaded`, `platform_file_content_downloaded`, and `platform_file_deleted`. Turn the Compliance API on before depending on it.